Self-hosting Claude Code sessions means running them on infrastructure an organization owns, using the self-hosted environments that Anthropic announced in public beta on Aug 6, 2026. According to Anthropic, self-hosting is "for teams whose network, tooling, or compliance requirements call for it." Anthropic attaches a condition as well: it needs a team to own setup and upkeep.